**I maintain several Claude Code plugins in one marketplace and want them to reuse a common file. Can I just declare something like `../shared-utils` in each plugin?**

No. A component path that points outside the plugin as written, and `../shared-utils` is exactly that, is rejected with the "path escapes plugin directory" error. Claude Code then drops that path while loading the rest of the plugin.

For plugins in the same marketplace, share the file through a symlink placed inside the plugin directory. The link has to follow the marketplace symlink rules. Claude Code checks where a symlink leads, and one that goes outside the plugin without being allowed by those rules produces the same error.